**No way to tell whether a fix worked**

Picture a team that suspects a timestamp in its system prompt is costing reasoning on Claude Sonnet 5.5, a model with preserved thinking, where a re-rendered system prompt invalidates replayed `thinking` blocks. Its app cannot record outgoing Claude API request bodies. Everything later in the migration is measured through such recordings, so the team has nothing yet to diff or replay. Its first change, ahead of the prompt fix, is adding request-body capture.